The `server_tool_use` object inside a Claude Messages API response's `usage` holds `web_fetch_requests`, the number of web fetches the request performed. Web fetch is the tool that lets Claude retrieve webpages and PDF documents. In the example below, the request made one fetch and used 25,039 input tokens and 931 output tokens:

```json
{
  "usage": {
    "input_tokens": 25039,
    "output_tokens": 931,
    "cache_read_input_tokens": 0,
    "cache_creation_input_tokens": 0,
    "server_tool_use": {
      "web_fetch_requests": 1
    }
  }
}
```